**Passing an output format as a dict on `anthropic` 1.x**

Python code can describe the output format of a Claude API call with a plain dict, or hand a model class to an SDK helper. After upgrading the `anthropic` Python SDK from 0.x to 1.x, helpers given a class keep `output_format=Model` exactly as written. Dicts no longer go through `output_format`, even when the call is a helper method. They move under the `"format"` key of `output_config`. With `fmt` standing for the dict:

```text
before:  output_format=fmt
after:   output_config={"format": fmt}
```